**Q: I'm new to the Parallel Search plugin in Claude. Isn't web monitoring handled by one single tool that anyone can use?**

No on both counts. Web monitoring, which tracks changes over time, is covered by four tools in the Parallel Search plugin: `web_monitor_create`, `web_monitor_list`, `web_monitor_events` and `web_monitor_cancel`. Monitoring also isn't open to everyone, since it requires signing in to Parallel. Once you're signed in, each scheduled monitor run is billed. The plugin's Claude marketplace listing adds that tool availability varies by account and client, so check which of the four appear for you.